# Briefing: Non-Appointment Tools in Appointment Booking for GoHighLevel

**Subject.** Appointment Booking for GoHighLevel is a MakeBox plugin offered in the Claude marketplace. This briefing covers the parts of it that extend past calendars.

**Claimed scope.** According to the plugin's listing, users receive all MakeBox tools for GoHighLevel, not only the ones for appointments. The listing counts more than 700 actions. It names these areas and indicates that there are more:

- contacts
- conversations
- deals
- workflows
- invoices
- emails
- social posts
- AI agents

**The skill for this work.** Among the plugin's skills, `more-gohighlevel-tools` is the one that handles everything in GoHighLevel apart from appointments. It can read or change those other parts, and it can show everything MakeBox is able to do there. Its description gives instructions on timing: the skill is for cases where no other installed skill fits, and it is to be used always before the first tool call.

**Connection.** The plugin comes with a connector called Makebox Ghl, which connects to `mcp.makebox.ai`.

**Plan coverage.** The listing addresses coverage in one sentence: "One MakeBox plan covers all the tools and all MakeBox plugins for GoHighLevel." By that statement, the same plan applies to the appointment tools, the wider set of actions and the other MakeBox plugins for GoHighLevel.